**TypeScript: signature and imports for limiting where the browser can navigate?**

The browser toolset (beta) in Anthropic's TypeScript SDK accepts a `urlPolicy` function. Both `BetaURLContext` and `ToolError` come from `@anthropic-ai/sdk/helpers/beta/toolsets`.

```typescript
import { type BetaURLContext, ToolError } from "@anthropic-ai/sdk/helpers/beta/toolsets";

function urlPolicy(ctx: BetaURLContext, url: string): void {
  if (!isAllowed(url)) {
    throw new ToolError(`blocked: ${url} is not on an allowed host`);
  }
}

const browser = new MyBrowser(backend, { urlPolicy });
```

Returning nothing allows the URL. Throwing `ToolError` stops `navigate` from running, and Claude reads the message. `isAllowed` is your own boolean test, `MyBrowser` is your driver class extending `BetaAbstractBrowserToolset20260801` (its constructor passes the options on to `super`), and `backend` is the object that operates the browser. The policy sees only `navigate` URLs and isn't a network control.